**Unsaved edits come first when removing a Linked billing app**

Pending edits on the **Settings** tab need to be saved or discarded before a developer removes a Linked billing app there. The removal can't be reversed and unlinks every customer. From the Claude Console's OAuth apps page, the app's row menu provides **Delete** as another way in. On the **Settings** tab itself, the control is under **Danger zone**: click **Delete app**, then confirm with **Delete app**. Linked billing is a beta feature of Claude Platform OAuth.